# How to list artifact connector shares with the Compliance API

Live sharing lets a member share one of their connectors (MCP servers) on an artifact. The calls that the member approves then run with that member's access when other people view the artifact, as far as the organization's sharing settings allow, and results can be saved in the artifact. The Compliance API activity feed reports when these shares begin and when they are revoked.

1. Request the shares that were turned on:

```
GET /v1/compliance/activities?activity_types[]=claude_artifact_connector_share_created
```

Keep paging until `has_more` is `false`, because a page can hold fewer than `limit` activities while more remain.

2. From each record, read `claude_artifact_id` (the artifact), `mcp_server_id` (the tagged ID of the shared connector) and `approved_call_count`. That count is the number of distinct connector calls the member approved. The calls themselves are absent from the record.

3. Check `action`. A value of `created` marks a new share. A value of `replaced` means that this share superseded the same member's earlier share of the connector on that artifact and brought a new set of approved calls. You will never receive `unspecified`. Values may be added later, so handle anything unfamiliar as `created`.

4. Request the revocations:

```
GET /v1/compliance/activities?activity_types[]=claude_artifact_connector_share_revoked
```

After a revocation, the artifact no longer runs that connector's calls with the member's access. The record includes `claude_artifact_id` and `mcp_server_id` as well.

5. Keep two parties apart in revocation records. The member whose share it was is in `shared_by_user_id`. The `actor` is whoever revoked the share, or the system when the sharing member was found to have view access only.

Shares can also stop working without any revocation activity, so this list does not prove that a share still runs.